SKILL.md frontmatter is the YAML metadata that identifies an Agent Skill to Claude. Two fields are mandatory in it. The first, `name`, is capped at 64 characters. The second, `description`, is capped at 1,024 characters and has to contain some text, since an empty value is not allowed. One restriction covers both fields: XML tags cannot appear in either of them. These two values are the Skill's metadata, the part of every Skill that gets pre-loaded at startup.